Lower cost drives the model choice in the Claude API example for moderating a batch of user messages in one call. The request has three parameters: a model, a token limit of 2048 raised to handle batches, and one user turn whose content is the variable `assessment_prompt`, containing the messages and unsafe categories. In Python:

```python
response = client.messages.create(
    model="claude-haiku-4-5-20251001",  # Using the Haiku model for lower costs
    max_tokens=2048,  # Increased token limit to handle batches
    messages=[{"role": "user", "content": assessment_prompt}],
)
```

The selected model is Haiku, identified as `claude-haiku-4-5-20251001`.